**List Dreams and Get a Dream (Claude API beta)**

List Dreams returns the dreams in the workspace, newest first. Get a Dream returns a single one by ID, so that its status, output memory store and token usage can be checked. In the Claude API beta, a dream represents an asynchronous job that uses past sessions to produce a reorganized version of a memory store.

```
GET /v1/dreams
GET /v1/dreams/{dream_id}
```